**Q: My dashboard converts null skill spend to zero. Is that safe?**

It hides a real difference. In the Claude API's Get Skill Usage endpoint (`GET /v1/organizations/analytics/skills`; Claude Enterprise plan, `read:analytics` scope), `estimated_overage_spend` and `attributed_list_price` are both null when spend reporting is not enabled for the organization. They are also null on `office_agent` product cuts dated before 2026-06-18, the date Office Agent attribution data starts. `attributed_list_price` is additionally null on `chat` product rows, and on ungrouped rows when no attributable usage exists. The string "0" says something else. For `estimated_overage_spend`, it means no overage spend was attributed to the skill. For `attributed_list_price`, it means attributable usage existed but none was attributed to this skill.